**Getting the Anthropic C# SDK's spans into your traces**

Receiving the spans that the Anthropic C# SDK emits takes one configuration step in your OpenTelemetry setup: the tracer provider has to be given the SDK's tracing source. This applies to the native tracing that the Anthropic.Aws package gained on 2026-10-14 with release 0.6.0. If the SDK's spans are missing from your traces, check that the provider includes this name, which ends in an asterisk:

```text
com.anthropic.sdk.csharp*
```